To say which endpoint of a Claude Desktop deployment configuration an update affected, the Compliance API feed (`GET /v1/compliance/activities`) uses a path. List elements carry their JSON-quoted name in brackets, as in `mcp.managedServers["<server name>"].url` for a managed MCP server and `group_settings["<group id>"].banner.linkUrl` for a group's banner link. The other paths are `banner.linkUrl`, `otlp.endpoint`, `inference.baseUrl`, `inference.credential.ssoStartUrl` and `inference.credential.oidc.issuer`, along with `.authorizationUrl`, `.tokenUrl` and `.resource`. The path is the value of `setting` in each `endpoint_changes` entry of the `claude_desktop_deployment_configuration_updated` activity.